Kenji writes the weekly infrastructure summary for his team and wants each Claude Code revocation to say what it was aimed at: one runner, a whole pool, a single session or an automated agent.

The `claude_code_credential_revoked` activity in the Claude Compliance API (`GET /v1/compliance/activities`) names the subject through optional fields. `runner_id` (for example "ccrunner_01HX...") appears when the revocation targeted every credential delegated from a runner. `runner_pool_id` ("ccpool_01HX...") does the same for a runner pool, and `session_id` ("cse_01HX...") for a session. `agent_id` ("cagt_01HX...") names an agent identity when the revocation targeted every session that identity created. Each of these fields is optional and can be null, so Kenji's script should check which one holds a value and word the summary line from it.